Elena maintains an SVG tool and has gathered her review skills, agents and hooks for Claude Code into a folder named `svg-splitter-review`. Before the other contributors install it, she wants to see that it loads and behaves on her own machine.

The folder is a Claude Code plugin, one installable unit that bundles those components, and it can be tried locally before it is shared. Elena starts a session and points the `--plugin-dir` flag at the plugin's folder:

```
claude --plugin-dir ./svg-splitter-review
```

During the test, each hook runs twice if the original `hooks` object is still in her `settings.json` as well as in the plugin's `hooks/hooks.json`. After she confirms that the plugin works, she removes that object from `settings.json` and deletes the originals from `.claude`.